**Q: After all the clause-level detail, does `/review-contract` give me a big-picture summary I can read quickly?**

It does, in Step 7, called the Business Impact Summary. The `/review-contract` skill, from the Legal plugin in Anthropic's knowledge-work-plugins repository, tells Claude to cover four things there. An overall risk assessment gives a high-level view of the contract's risk profile. The top 3 issues identify the most important items to address. A negotiation strategy recommends which issues to lead with and what to concede. Timeline considerations note any urgency factors that affect how to negotiate. Qualified legal counsel should review the summary before anyone relies on it for legal decisions.